An accounting assistant inherits a transaction file from a colleague and is repairing its column titles for upload to TRES Finance. Changing `amount` to `Amount` was easy, but she is stuck on four columns called `wallet_address`, `third_party`, `type` and `hash`, which have no obvious match.

The tres-upload-tx-header-validation skill, in the TRES Finance plugin for Claude Code, gives these four as examples of what the bulk transaction upload CSV expects:

- `Organizational Wallet` instead of `wallet_address`
- `Participating Wallet` instead of `third_party`
- `Financial Action` instead of `type`
- `Transaction Hash` instead of `hash`

TRES wants display names, the human-readable titles with spaces and title case, and it rejects programmatic snake_case keys. In these four cases the wording itself changes, so she has to type the display name exactly as shown; `Wallet Address` or `Third Party` is not among the required names.